About 13 tickets, each handed to its own Claude subagent along with the matching pull request, were run in parallel by a single engineer. The engineer worked at Commure, and the account comes from the company's CEO and founder, Tanay Tandon, quoted in the August 2026 "Claude Code guide for startups" from Anthropic. Tandon also said that engineers there direct fleets of agents, keep several pull requests open at once, and ship fixes for production data problems on the day they are discovered.